While writing setup instructions for a new Python service, a platform engineer named Tomás adds a step that installs Claude Code on every build machine. The service runs an agent through the Claude Agent SDK, and he assumes the library cannot work unless the Claude Code program is set up beside it first.

For most installs that step is unnecessary. The Python Agent SDK bundles a native Claude Code binary, and the TypeScript Agent SDK does too, so installing the SDK package usually brings what the agent loop needs. The word "most" matters, because some installs do need a separate Claude Code install. The Agent SDK quickstart has an install note that identifies those cases. Tomás should check his build machines against that note, and he can drop the extra step if they are not among the exceptions.